Wrench Board is a tool that helps independent technicians figure out complex electronics repairs. It won second place in Anthropic's Built with Opus 4.7 hackathon. Its creator, Alexis Chapellier, is from Reignier-Ésery, France. He spent years fixing electronics before he created RepairMind, an AI-powered management platform for repair shops, and Wrench Board was his entry in the hackathon.